Frozen set, judgment, runner: these make up the minimal eval for Claude API preserved-thinking fixes that affect model behavior when no eval exists yet. Preserved thinking (Claude Fable 5.2, Sonnet 5.5+ and others) binds thinking blocks to unedited history. The frozen set holds 20-30 real conversations from the capture. The judgment is whichever is cheapest for the workload: golden outputs to diff against, a short rubric, or an automated checker. The runner replays one configuration and reports pass rate beside break share, the share of conversations with a break. Three arms are approved as one budget.